**How did Cyera hook Claude up to its business data so employees could query it themselves?**

Cyera, the company whose AI security platform finds and classifies enterprise data, connected Claude directly to a semantic layer in Snowflake. Steve Klementowski, Cyera's VP of AI, said the company's data engineering team built that layer over Cyera's go-to-market and enterprise data. He put its size at 30 or 40 tables and described them as "all very well defined and documented." He credited "a very strong data engineering team" with the work. In the same interview with Anthropic, Klementowski said everyone at Cyera is now doing self-service analytics.